`if (!seenEventIds.add(id)) continue;` is the duplicate filter in a Java reconnect loop for Claude Managed Agents. The variable `seenEventIds` is a `HashSet<String>` that was filled with the ID of every past event in the session. Adding an ID that the set already holds returns false, so the loop moves on. The example uses the Anthropic Java SDK's beta API, and its direct stream iteration needs version 3.3.0 or later.

```java
try (var stream = client.beta().sessions().events().streamStreaming(session.id())) {
    var seenEventIds = new HashSet<String>();
    for (var past : client.beta().sessions().events().list(session.id()).autoPager()) {
        Optional<Map<String, JsonValue>> obj = past._json().orElseThrow().asObject();
        seenEventIds.add(obj.orElseThrow().get("id").asStringOrThrow());
    }
    for (var event : stream) {
        Optional<Map<String, JsonValue>> obj = event._json().orElseThrow().asObject();
        var id = obj.orElseThrow().get("id").asStringOrThrow();
        if (!seenEventIds.add(id)) continue;
        // handle the new event
    }
}
```